`CitationCharLocation` is the citation type for plain text documents in the Claude API C# SDK. It exposes `CitedText`, the quoted passage, along with `StartCharIndex` and `EndCharIndex`, which locate the passage by character position. It arrives inside a `TextCitation` union in `TextBlock.Citations` and can be matched with a `case` on the union's `.Value`.

```csharp
switch (citation.Value)
{
    case CitationCharLocation c:
        Console.WriteLine($"{c.CitedText} (chars {c.StartCharIndex}-{c.EndCharIndex})");
        break;
}
```